`SDKContextUsage` is the TypeScript Agent SDK's structured form of the `/context` report, which breaks down how a Claude Code session uses its context window. The SDK delivers it as the `context_usage` field on the `SDKAssistantMessage` that carries a `/context` result. The type is exported by Agent SDK v0.3.232 and later.

```typescript
import type { SDKContextUsage } from "@anthropic-ai/claude-agent-sdk";

function summarize(usage: SDKContextUsage) {
  return `${usage.model}: ${usage.total_tokens} tokens`;
}
```